**Editing `auth` on a Claude Tag credential without its secret**

Leaving the secret out of a credential update fails if the update alters some other `auth` field or widens the set of requests the credential matches. The beta Claude Tag API (Claude Enterprise organizations only) then responds with status `400`:

```text
auth: must include the secret in an update that lets the credential match more requests or changes another field of auth
```

Put the secret in `auth` (`Auth` in C# and Go) and send the update again. The matching code is `credential_auth_required`.